The hiring-screener skill in Anthropic's small-business plugin produces an ordered, evidenced list of candidates. It does not hire anyone. The business owner keeps that decision and supplies context found on no resume and in no rubric (the job post's scoring criteria): a reference they trust, how the role fits the crew, and what they saw in the interview. The skill says this is the owner's job and should stay so.